"Agents that remember" is a 45-minute workshop at Code with Claude, led by Sam Jiang of Anthropic. The event schedule places it from 12:00 to 12:45. The workshop starts from a problem that its description puts this way: "Every time you close a session, your agent loses everything it learned." Its subject is memory that lasts from one session of a Claude agent to the next.